Meeting notes assembled in a Java `String` can become an uploaded Claude API file straight from memory. With the Anthropic Java SDK, convert the text to bytes, give the upload a filename, and declare the content type `text/plain`. Because the `MultipartField.<InputStream>` builder takes a stream in `value(...)`, the bytes are wrapped in a `ByteArrayInputStream`. Use this expression as the argument of `FileUploadParams.builder().file(...)`, then call `client.files().upload(params)`.

```java
MultipartField.<InputStream>builder()
    .value(new ByteArrayInputStream("content".getBytes()))
    .filename("document.txt")
    .contentType("text/plain")
    .build()
```